**Resuming when the background service is missing your terminal's credential**

Your terminal may hold a key or token that the Claude Code background service lacks. In that case, the way to continue the session is to run `claude --resume <id>`, with the ID of the session in place of `<id>`. Claude Code states both the command and the cause in a single line:

```text
Run claude --resume <id> — the background service lacks this terminal's key or token
```